**I'm on the Vertex AI credentials card in Claude Desktop. Does it need a specific region, and can I give it several credentials as fallbacks?**

The region can be `global`, and you must supply exactly one credential source, not several. When configuring Claude Desktop by hand for Google Cloud's Agent Platform (Google managed), enter your project ID in **GCP project ID** and your region in **GCP region**. For the credential, the **GCP credentials file path** field accepts the file produced by this command, which sets up Application Default Credentials:

```bash
gcloud auth application-default login
```

Other ways to sign in exist as well, but whichever you use, provide only one source.